`HTTP 403 Forbidden` in the tunnel client's log of a Claude Enterprise MCP tunnel isn't solved by a new token. Check each restriction that your organization uses:

* **IP allowlist:** Ask an Owner (Owner or Primary Owner) to add any missing egress address.
* **Forward proxy:** Allow WebSocket upgrades.
* **Tenant Restrictions:** On the forward proxy, include the tunnel's organization in any Tenant Restrictions list.

For a research preview tunnel, these fixes apply only on release 3.0.0 or later.